Creating and updating events, registering and segmenting participants, and monitoring engagement are the management capabilities that the Claude marketplace listing attributes to the Livestorm plugin. The listing words this as "Create and update events, register and segment participants and monitor engagement." These actions are performed from within Claude on the user's Livestorm webinars.